**I figured the local Whisper option in the Zoom plugin's RTMS examples streams audio continuously like the Deepgram one. Does it?**

It doesn't; it transcribes in batches. The local Whisper example in the Zoom plugin (anthropics/knowledge-work-plugins) loads `new Whisper("base.en")` from `whisper-node`. It appends each audio buffer from the `@zoom/rtms` client, transcribes once the buffer length reaches `BUFFER_SIZE`, and then empties the buffer:

```javascript
import { Whisper } from "whisper-node";

const whisper = new Whisper("base.en");
let audioBuffer = Buffer.alloc(0);
const BUFFER_SIZE = 16000 * 10; // 10 seconds at 16kHz

client.onAudioData(async (buffer, timestamp, metadata) => {
  audioBuffer = Buffer.concat([audioBuffer, buffer]);
  if (audioBuffer.length >= BUFFER_SIZE) {
    const transcript = await whisper.transcribe(audioBuffer);
    console.log(`[Whisper]: ${transcript}`);
    audioBuffer = Buffer.alloc(0);
  }
});
```

The code comment describes the threshold as 10 seconds at 16kHz.